**What's needed on the Anthropic side before S3 setup?**

*I'm an AWS admin, so I assumed I could do the whole EFS bucket setup alone. Am I missing anything?*

Two things. Customer-owned storage on Amazon S3, the Enterprise Frontier Safeguards (EFS, beta) feature that keeps a workspace's Sealed Safety Data in your own bucket, needs:

- **An Organization Admin in the Claude Console.** This person gets the setup file and connects the bucket.
- **Access to EFS for your organization.** Open the Programs page in the Claude Console at https://platform.claude.com/settings/programs. If the organization has access, Enterprise Frontier Safeguards appears there with a **Configure** button.

Confirm both before you start creating resources in the cloud account.